Someone who clicks a link and then sees Claude Code asking whether to trust a directory is seeing expected behavior. Opening a session through a URL does not bypass anything: `CLAUDE.md` and the permission rules of the chosen directory take effect just as they would in any other session. This holds for every session started by a `claude-cli://` deep link.